Why do some runs cost far more than others when the tool list never changes? That question came from the builder of a scholarship-application helper, whose long sessions on university portals used many more tokens than short ones.

The toolset definition of the browser use tool (`browser_toolset_20260801`), about 6,600 input tokens with default members, is only the starting amount. What the application sends back to Claude in tool results is counted too. Screenshots and `zoom` images are billed as image input. Text results consume tokens as well: accessibility trees (the structured view of a page's elements), page text, and console or network entries. A session that captures many screens and reads many long portal pages returns much more of this content than a quick lookup does. To see the exact total for any request, he can read `usage` in the response.